"Tool result audience" is one of three problems in scope for the MCP Core Primitives Working Group. In the Model Context Protocol, `content` and `structuredContent` encode the format of a result and leave its destination open. Four consumers can each need different data from the same call: the model, programmatic code, an MCP App view, and the user. The work covers keeping audience distinct from format in the result contract.